Context awareness belongs to Claude Sonnet 4.5 and Claude Haiku 4.5 and to no other Claude model. These two keep track of how much of their context window remains as a conversation goes on through the Claude API. The practical effect shows in long-running tasks, which the model can manage against the space actually left, with no need to guess the number of remaining tokens.